To inspect a contributor's work quickly, an open-source maintainer named Fern skips a normal clone and does this:

```bash
git init
git fetch <url>
git checkout FETCH_HEAD
```

The files and commits are there, but when she asks Claude Code for a cloud review, it refuses:

```text
Your checkout has no branches (detached HEAD only), which cloud review can't bundle. Create one first — `git checkout -b <name>` — then rerun /code-review ultra.
```

Those three commands leave a detached HEAD, a checkout with commits but no refs. For an ultrareview, started with `/code-review ultra` or the `claude ultrareview` subcommand, Claude Code packages the repository as a git bundle to upload it. It can't bundle a repository that has no branches or other refs, so it refuses before the cloud session starts. Fern creates a branch at her current commit with `git checkout -b <name>` and reruns the review.